To uncover unknowns (things a prompt to Claude leaves out about the real work), one author applies different patterns depending on the stage. Before building, the options are a blind spot pass, brainstorming and prototyping, interviews, references and an implementation plan. While the work is under way, implementation notes are kept. Once it is finished, the author turns to quizzes along with pitches and explainers. This phase-by-phase list comes from the Claude Code article "A field guide to Claude Fable 5," published on July 6, 2026.